**Every request from Claude Tag gets 401 or 403 at your gateway**

Blanket rejection, where even the connection check's token for the reserved **Control subject** agent fails, points to a misconfigured verifier in Claude Tag's federated agent access. Some value among the five standard token checks (audience, issuer, signing keys, time, subject) is wrong. A gateway that logs which check failed leads you to the cause quickest. With no such log, go through the five one by one. The correct values appear in the console's **Connect a gateway** dialog, visible before any address is typed in.